A local Claude Code session runs code on your machine. You start it from your terminal, your IDE, or the Desktop app with **Local** selected, and you chat with it in the place where you started it. A local session with Remote Control also runs on your machine but widens both lists. It can be started from the terminal, the VS Code extension, the Desktop app, or your phone or browser, and you can chat from claude.ai or the mobile app as well as from where it began.